Chloe automates code review for a partner's repository with `claude -p`. Its `.mcp.json` lists three tool servers. Two are useful, and the third is one she doesn't want starting on her machine. Editing the partner's file after every pull has become a chore.

Claude Code's `disabledMcpjsonServers` setting fits here: adding an entry rejects a `.mcp.json` server by name. Chloe adds the name of the unwanted server and leaves the other two out of the setting.

Doing this ahead of time matters because a `claude -p` session in a never-trusted folder connects `.mcp.json` servers without asking, approved or not. Rejecting by name is one of several ways to limit what runs in a repository you didn't write. The broader options remove more: `--bare` skips the project's `.mcp.json` servers along with its hooks, skills, custom commands and subagents, and `--setting-sources user` stops Claude Code from reading `.mcp.json` at all.